An App Attest app may receive a 400 error from a Covered Model such as Claude Opus 5.6 or Claude Fable 5.2 while the organization's Developer API keys reach the same model successfully. The remedy is to enable 30-day retention for the workspace the app belongs to. That change isn't limited to the app: Developer API key requests in the workspace fall under it too. This Claude API behavior arises in organizations that have legacy zero data retention, abbreviated Legacy ZDR.